A bike-share operator has two recurring agents on its self-hosted Claude Managed Agents server: a daily fleet report and a dock check every 15 minutes. During a spell of rate limiting, the daily report arrived a few minutes late, while one dock check was never tried again. The developer suspects a bug in the second job.

Both behaved as designed. Each is a scheduled deployment, an agent run at set times. When a scheduled run meets a temporary error, such as a rate limit, the server retries every 2 minutes for up to an hour. That is how the daily report recovered.

Frequent schedules are the exception. A schedule that runs more often than hourly gets no retries, so the 15-minute dock check had none. If a job depends on the server retrying after temporary errors, its schedule should run hourly or less often.